**Q: What goes in the request to declare the hosted computer tool on the first-party Claude API? Screen width and height? A beta header?**

Neither is needed. As the computer-use-best-practices README in anthropics/claude-quickstarts describes it, the hosted declaration on the first-party API is the computer *toolset*:

```json
{"type": "computer_toolset_20260801"}
```

This is a single entry with no name, and it declares one member tool per action, such as `left_click` or `zoom`. It takes no beta header and no display size. Coordinates are in screenshot pixels, and the screenshots you send establish that frame. The README notes that Vertex and Bedrock do not serve the toolset yet, so there the demo uses `computer_20250124` with its beta header.